A font-preview agent has a single busy pod, and its operator needs two idle ones, with addresses, to test whether pings get through between them. On Kubernetes, self-hosted Claude Managed Agents runs each session's tools in a sandbox pod in the namespace `cma`. This command lists those pods along with their addresses:

```bash
kubectl -n cma get pods -l anthropic.com/role=sandbox -o wide
```

The ping check, which shows whether the network plugin lets pings bypass network policies, needs two pods from that list. Both must be running, and no session may have run a command in either. If two such pods aren't there, start two sessions of an agent that has no tools and send each session a message. Then take the first pod's name and the second pod's address for the ping.